Claude's memory lets Claude remember context from a user's chats and carry it into new conversations and into Claude Cowork tasks, provided Cowork runs in the cloud rather than locally on the computer. For Free, Pro, Max, and Ultra plans, memory is on by default on the web, in Claude Desktop, and in Claude Mobile, where the app should be updated to its latest version. On Team and Enterprise plans, owners control whether memory is available.